"Unique", in the duplicate-key check (Class 8) of the Claude for Manufacturing data-consolidate skill, means unique at the tab's grain, as the contract sets it. The grain is the combination of fields that identifies one row on a tab. On the `production_output` tab, that combination is production work order, shift and production day. A work order that appears on two shifts therefore produces two legitimate rows and is not treated as a duplicate.